The Zoom plugin's SDK error code reference, in Anthropic's knowledge-work-plugins repository, has four entries tied to a single platform. Windows has two: 8 means the SDK is not authorized, and 100000400 means the meeting join failed. On iOS, `MobileRTCMeetError_Success` means success. On Android, `MEETING_STATUS_INMEETING` means the app is in the meeting.